**Q: I work at a multi-manager firm. I assume the skills and memory Claude builds up get pooled across all our pods so everyone benefits. Is that how Anthropic describes it?**

No, it describes the opposite. According to Anthropic's guide "The AI investment firm," at multi-manager firms, skills and memory are kept separate for each pod. A pod is one of the separate investment teams inside such a firm, and a skill is a written account of how a piece of work gets done. One pod's skills and memory are not pooled with another's.

The guide lists this under its control that access follows existing permissions, alongside the rule that each agent gets only the access its task needs.